A purchasing assistant has a supplier's catalog open in one tab, a list of needed parts in a second and an order form in a third. She flips between them, copying part numbers and losing her place every few rows.

Claude in Chrome, Anthropic's browser extension for paid plan users on Chrome, handles work that spans several pages. Claude can see and work across all tabs within the same tab group, which gives it a larger context than a single page. It can reference information in one tab and coordinate actions across the others.

The condition is the grouping: this view covers tabs that share a tab group. She keeps the catalog, the parts list and the order form together in one group, then asks Claude to match each listed part to the catalog and enter it on the form.